A backend engineer at an events company already runs a real-time server and now has to write the part of a live poll that runs inside the Zoom meeting. He needs each attendee grouped with others from the same meeting, their votes sent up, and fresh results drawn on screen.

The Zoom plugin's Collaborative Apps guide, in Anthropic's knowledge-work-plugins repository, shows the client side of its server relay pattern:

```javascript
const socket = io('https://your-server.com');
const { meetingUUID } = await zoomSdk.getMeetingUUID();
socket.emit('join', { room: meetingUUID });

socket.on('state-update', (state) => renderApp(state));
socket.emit('action', { type: 'vote', option: 'A' });
```

The client opens a Socket.io connection to the backend, reads `meetingUUID` from `zoomSdk.getMeetingUUID()`, and emits `join` with that value as the room. Votes go to the server as `action` events. Because the backend is the source of truth, the app re-renders with `renderApp(state)` whenever a `state-update` event arrives.